On a pet-adoption matching site, a new engineer is asked to point Claude's traces at a different monitoring account. He can see the current setup in the Claude Console but cannot edit it.

His role explains it. OpenTelemetry destinations, which tell the Claude API where to send spans and how to authenticate, can be added and changed only by someone with the admin role in the Claude Console organization. The developer role is allowed to view destinations, nothing more. He can either ask an admin to make the edit or be given the admin role.

If the site used Claude Platform on AWS, there would be one extra point: users there get into the Console by signing in through the AWS Console. Destinations are managed on the organization's OpenTelemetry settings page, https://platform.claude.com/settings/opentelemetry.